"Not checked, and why" is section 9, the last numbered one, in the dossier template of Anthropic's binder-gauntlet skill for de novo miniprotein binders. It lists every item from Parts A and B of the skill that was not run, for reasons such as tool absent, licence, time, or no sequence available. It also lists every lab-only property: expression/SEC, affinity/kinetics, specificity panel, Tm, protease/serum stability, structure, immunogenicity assays and PK.